Ahmed booked a trip through a travel company whose chat assistant runs on the Anthropic API. He typed his name and itinerary into it, and now he wants to know how that information is handled. He opened Anthropic's Privacy Policy, assuming it governed the conversation.

In this arrangement it does not. Anthropic's Privacy Policy does not apply where Anthropic acts as a data processor, meaning it processes personal data on behalf of commercial customers using Anthropic's Commercial Services. In those cases the commercial customer is the controller of the data. Here that is the travel company, so Ahmed should review the travel company's own policies for information about how it handles his personal data. The same holds for anyone whose details reach Anthropic through a business's use of its Commercial Services.